**Q: I assumed any Claude API key could read connector analytics for any organization. Am I wrong?**

That assumption doesn't hold. The Claude API's beta Get Connector Usage endpoint, `GET /v1/organizations/analytics/connectors`, which reports per-connector usage for an organization, has two requirements. First, the organization has to be on a Claude Enterprise plan. Second, the request has to use an API key that carries the `read:analytics` scope. Both conditions apply together, so an Enterprise organization still needs a key with that scope, and having the scope in mind doesn't help an organization on a different plan. Check the plan first and the key's scope second before you build a report on this endpoint.